**A missing float-formatting rule in the toml migration**

Mapping Python int and float to the TypeScript `number` type does not settle how floats are printed, and the int/float→number row in rulebook section S2 was silent on `str(float)` versus `String(number)`. In the toml 0.10.2 migration, the rulebook port (Translation A) returned `"Infinity"` from `_dump_float(Infinity)`, invalid TOML where Python writes `inf`, and left a `TODO(port)`. The scratch port (Translation B) matched Python byte for byte, with `formatFloat` giving `nan`, `inf` and `-inf`. Calling the mapping knowable and closed-form, the run1-toml difference report in Anthropic's `code-migration-kit-with-claude-code` repository gave B "native right" and raised Amendment 3.